The Contract Reasoning skill in Anthropic's Claude for Healthcare plugin has no database migration. If a plugin upgrade changes the schema, the documents server announces this on startup and names the file to delete: `~/.claude/data/healthcare/documents/data.sqlite`. The `parsed/` cache can stay in place. The next time the user runs `/contracts`, the corpus is re-ingested automatically.